`options.env` is the place where the Agent SDK runtimes in Anthropic's commerce-agents repository select a platform. The Anthropic API is the default, and each other target has its own environment variable. AWS Bedrock can be chosen with either of two, while an in-house gateway is reached through a base URL variable.

```
GCP Vertex AI      CLAUDE_CODE_USE_VERTEX=1
AWS Bedrock        CLAUDE_CODE_USE_BEDROCK=1 or CLAUDE_CODE_USE_MANTLE=1
Microsoft Foundry  CLAUDE_CODE_USE_FOUNDRY=1
In-house gateway   ANTHROPIC_BASE_URL
```